An appliance-repair helper combines a manual lookup function, fixed guidance, manual excerpts and a technician's chat. Its developer wants each part stored separately and needs to know where the markers go. Prompt caching in the Claude Messages API does this with four breakpoints, each written `"cache_control": {"type": "ephemeral"}`. They go on the last tool in `tools`, on two text blocks in a `system` list (instructions first, documents second), and on the final user message's text block. With the Python SDK:

```python
client = anthropic.Anthropic()

response = client.messages.create(
    model="claude-opus-5-6",
    max_tokens=1024,
    tools=[
        # ...earlier tools
        {
            "name": "get_document",
            "description": "Retrieve a specific document by ID",
            "input_schema": {
                "type": "object",
                "properties": {"doc_id": {"type": "string"}},
                "required": ["doc_id"],
            },
            "cache_control": {"type": "ephemeral"},
        },
    ],
    system=[
        {"type": "text", "text": "...instructions",
         "cache_control": {"type": "ephemeral"}},
        {"type": "text", "text": "...manual excerpts",
         "cache_control": {"type": "ephemeral"}},
    ],
    messages=[
        # ...earlier turns
        {"role": "user", "content": [
            {"type": "text", "text": "Why won't the dryer heat?",
             "cache_control": {"type": "ephemeral"}},
        ]},
    ],
)
```